`client.files.upload` in the Anthropic Python SDK is the first of three steps for analyzing your own data with the Claude API's code execution tool. It sends the file to the Files API. Next, the user message references the file in a `container_upload` block beside a text block holding the instruction. Finally, the request includes the tool.

```python
client = anthropic.Anthropic()

file_object = client.files.upload(file=Path("data.csv"))

response = client.messages.create(
    model="claude-opus-5-6",
    max_tokens=4096,
    messages=[
        {
            "role": "user",
            "content": [
                {"type": "text", "text": "Analyze this CSV data"},
                {"type": "container_upload", "file_id": file_object.id},
            ],
        }
    ],
    tools=[{"type": "code_execution_20250825", "name": "code_execution"}],
)
```